Priya is writing the program that carries out browser actions requested through the Claude beta Messages API, and she needs to know how to tell one request from another so she can route each to the right handler.

Every call in the API's browser toolset arrives as a `tool_use` block with the same outer shape. It has `type: "tool_use"`, an `id` string, and `toolset_name: "browser"`. The `name` field says which action is wanted, such as `"scroll"` or `"key"`, and `input` holds fields specific to that action. An optional `caller`, of type `BetaToolUseCaller`, tells which party invoked the call: the model directly, or a server tool on its behalf.

```json
{
  "type": "tool_use",
  "id": "call_1",
  "name": "wait",
  "toolset_name": "browser",
  "input": {"duration": 2}
}
```

Priya can check `toolset_name` first, branch on `name`, and then read `input` by that action's rules.